**Q: Quick sanity check: creating a Zoom user over SCIM2 is a POST to the same path that lists users?**

Yes. In the Zoom SCIM2 API, `/scim2/Users` serves both purposes. `GET /scim2/Users` lists users and has the operation ID `userSCIM2List`, while `POST /scim2/Users` creates a user and has the operation ID `userScim2Create`. These entries appear under the User tag in the SCIM2 endpoint inventory of the Zoom Plugin, the Claude plugin in Anthropic's knowledge-work-plugins repository. When matching operation IDs in code, mind the casing, since the create call spells it `Scim2` and the list call spells it `SCIM2`.